**Do projects in the new projects experience need a different set of Compliance API endpoints?**

No, the same ones return them. A claude.ai project bundles related chats with custom instructions, knowledge base content, and attached files or text documents. The Compliance API exposes projects through four endpoints:

* List projects
* Get project details
* List project attachments
* Get project document content

These also cover the new projects experience, in which Claude runs the work in remote sessions. Expect some differences there: attachments sort by file path, and file IDs use the `claude_proj_file_` prefix.

Access is limited to Claude Enterprise organizations. Use a Compliance Access Key with the `read:compliance_user_data` scope, because an Admin API key gets 403 Forbidden.